# Email, Call Script and LinkedIn Message Compared: Common Room compose-outreach

The compose-outreach skill in the partner-built Common Room plugin (Anthropic's knowledge-work-plugins repository) has Claude write three clearly labeled drafts, following `references/outreach-formats-guide.md`.

| Format | Parts | Length and rules |
|---|---|---|
| Email | Subject line and body | Body of 3–5 sentences |
| Call script | Opening, value bridge, ask | Opening of 1–2 conversational sentences; value bridge of 2–3 sentences tied to a signal; a single low-friction ask, such as a 15-minute call |
| LinkedIn message | One message | Under 300 characters; warm, personal, no pitch |

The three differ in shape but share their inputs. All are written from the same 1–3 strongest hooks, which Claude ranks by how recent they are (last 7–14 days), how specific they are and how relevant they are to what the user's product delivers. A specific hook is something the target actually did, such as asking a community question or making a wave of new hires. An industry trend or "I noticed you're a customer" does not count.

Tone has two inputs. Inbound or community signals call for a warm, conversational voice, while cold or executive outreach calls for a more formal one. Where Spark is available, Claude also reads the contact's `sparkSummary` for persona, background and influence signals and lets it guide tone and angle.

With company context, meaning what the user's company sells and to whom (its ICP), the value bridge is grounded in the user's product and positioning. That context is loaded only for steps involving fit, ICP or positioning, never for plain lookups. Claude tries `Me.company` (name, domains, summary) first, then an Organization lookup, then a web search, and asks the user once per session if both fallbacks come up empty.